**Is there some toggle or extra beta that makes a Managed Agents agent report what it's thinking about in one-line updates, the way streamed Messages calls can?**

Those one-line updates are thinking titles, and Managed Agents doesn't offer them. The feature is turned on by setting `thinking.display` to `"titles"`, but an agent has no `thinking` field, so no display setting exists to change.

Thinking titles are a beta feature available only on the Messages API, where you stream the request, set the display value, and send the `thinking-display-titles-2026-12-01` header. To follow what an agent in Managed Agents is doing, use session events.